**Our team uses several AI tools. My understanding is that Remote MCP isn't pitched as being for Claude alone. Is that correct?**

Yes, that matches how Remote MCP is described. Its listing in the Claude marketplace says that Remote MCP "gives any AI tool a live, secure connection" to Remote's global employment infrastructure, which the listing describes as contracts, payroll, compliance, legal entities, org structure, and time off. The words "live" and "secure" are the listing's own description of the connection. The marketplace page on claude.com offers an "Add to Claude" option, but the stated scope is any AI tool, and the tagline says the same: "Connect any AI to your Remote employment infrastructure."